When rewriting an old computer use declaration for the Claude API, most of the job is deletion. Drop the `computer-use-2025-11-24` beta, remove `name: "computer"`, and take out `display_width_px` and `display_height_px`, all of which `computer_20251124` used. What remains is a single entry with a new type:

```json
{"type": "computer_toolset_20260801"}
```

This is the computer toolset, the current and generally available request shape for letting Claude operate a desktop on the models and platforms that offer it.